A failed attempt in Anthropic's October 2026 subagent coding benchmark on Claude Managed Agents included any that a safety check stopped, the platform's safeguard refused a turn in, or the evaluation voided. Voids affected only the Claude Haiku 5.5 subagent configurations: 72 of 2,010 attempts with the delegation prompt, 57 from one run. Repeating that configuration's part of the run shrank its 4.2-point gap to Claude Opus 5.5 alone to 3.6 points (1.0 to 6.3). Dropping stopped and voided attempts on both sides gave 1.7 (4.4 fewer to 1.1 more). The evaluation's rules explain only part of the loss.